Devon curates recipes for a cooking site. Each recipe row holds a whole list of tags in one column, and he wants to count how often each individual tag appears.

A column holding a list is an array, and unpacking it into its elements is called flattening. The SQL dialect reference in the data-context-extractor skill (data plugin, Anthropic's knowledge-work-plugins repository) names a function for each warehouse:

```sql
-- BigQuery and PostgreSQL
UNNEST(array_column)
-- Snowflake
FLATTEN(array_column)
-- Databricks/Spark SQL
EXPLODE(array_column)
```

On Snowflake, Devon would access the flattened elements with `value`. Two dialects come with caveats. Although PostgreSQL and Redshift are grouped together, `UNNEST` is listed for PostgreSQL and array support is limited in Redshift. MySQL has limited native array support, so arrays there are often stored as JSON.